Reading through raw logs of a long-running agent that was restarted overnight, Callum notices that a few assistant replies have extra fields the others lack. He wonders whether his logger is dropping data.

This unevenness is expected in the TypeScript Agent SDK. Claude Code sets `user_message_uuid` (a string) and `user_message_uuids` (an array of strings) on a turn's first assistant message, and only under certain conditions, so both are optional on `SDKAssistantMessage`. When the turn continues one that a restart interrupted, the assistant messages that carry those fields also carry `resume_reason`, an optional string.

```typescript
if (message.type === "assistant" && message.resume_reason) {
  console.log("Continuing an interrupted turn:", message.resume_reason);
}
```

Callum should treat all three fields as possibly missing, and can use `resume_reason` to spot turns that continued after a restart.